Chats that continue in a project's remote sessions can be affected when the project is removed, because those sessions are deleted with it. This applies to projects in Claude's new projects experience. The ability to delete these projects and their files came to the Compliance API on December 11, 2026, and the export of whatever has to be retained should happen first.